An accessibility-audit agent crawls a large website, fixing page after page over a long run of tool calls. Its developer tracks tokens in a counter and pastes "please wrap up soon" into the conversation when the total climbs.

Claude Platform has a feature for this goal: task budgets. A task budget gives Claude a token budget that covers the full agentic loop, which helps the model self-regulate on long agentic tasks. The budget is advisory. It guides Claude, so the developer should not treat it as an enforced cap on spending.

Task budgets are distinct from effort. Effort, set with `output_config.effort` in the Messages API, controls how many tokens Claude spends when responding to a request. A task budget addresses the whole audit across all of its steps.